Four Anthropic APIs divide organization reporting, each by need. The Claude Code Analytics API covers Claude Code sessions, code changes, and tool usage, and it takes a Console Admin API key. The Usage and Cost Analytics API covers token usage and costs. The Claude Enterprise Analytics API covers engagement, adoption, and cost data for Claude Enterprise organizations. The Compliance API covers audit and compliance data and relies on key types of its own.